There are two places to find out which Claude API resources the `ant` command-line tool can work with. One is the API reference, which documents all of them along with endpoint-specific parameters, request fields and response schemas. The other is the terminal itself, where the CLI produces the full resource list on request. For that local listing, run the program with the help flag and no subcommand:

```bash
ant --help
```